**Adding GitLab on the Claude's connectors tab**

The **Claude's connectors** tab is where an admin adds a GitLab token to Claude Tag. The steps are:

1. Go to **Organization settings > Claude Tag** (https://claude.ai/admin-settings/claude-tag).
2. Under **Claude's access**, select **Claude's connectors** and click **Add**.
3. Search for **GitLab** and select it.
4. Paste the token into **Claude's personal access token** and click **Connect**.

If this is GitLab's first token, it is on in every workspace and channel once saved.